**Which IAM permissions does a bearer token need to call Claude in Amazon Bedrock?**

*I granted `bedrock-mantle:CreateInference`. Isn't that enough for my Bedrock API key?*

One more is required. For a bearer token (an Amazon Bedrock API key) to work with Claude in Amazon Bedrock, the IAM identity behind it must hold both of these permissions:

```
bedrock-mantle:CallWithBearerToken
bedrock-mantle:CreateInference
```

The requirement applies equally to short-term and long-term tokens. What differs is which identity you need to check. A short-term token carries the permissions of the IAM identity that generated it, while a long-term token carries those of the IAM user it belongs to. Add `bedrock-mantle:CallWithBearerToken` to the relevant identity so that it has the pair.